The choice between two MongoDB plugins for Claude depends on where the database runs and which MCP server is wanted. Someone with a non-Atlas MongoDB deployment, or someone who wants a MongoDB MCP Server running locally, should install MongoDB (Self-Managed MCP). Someone whose data is in MongoDB Atlas clusters, reached solely by way of the Atlas Managed MCP Server, is the intended user of the Claude marketplace plugin named MongoDB Atlas (Managed MCP).